An instructional coach at a middle school reviews lesson drafts that teachers produce with Claude. She has been asked whether any add-on is meant to make such drafts fit state expectations more closely, and she wants to report accurately what is promised and by whom.

The Learning Commons plugin makes a claim on this point. Its Claude marketplace listing says users can "Generate more precise, standards-aligned instructional content that supports coherent learning and reflects educational best practices and learning science." Those words are the listing's own description of the plugin, and she attributes them that way when she passes them to her teachers.

The same listing describes what connecting Learning Commons to Claude allows: aligning with all 50 states' academic standards, breaking them into granular learning components, and tracing learning progressions. It is at claude.com/marketplace/plugins/learning-commons-knowledge-graph.